A security team that wants to discover exploitable paths into its systems before an attacker does can attack those systems itself, acting as an adversary would. This practice is called offensive testing. In May 2026 Anthropic described Claude Opus partner offerings built for it, namely Wiz Red Agent, Palo Alto Networks' Unit 42 Frontier AI Defense, and CrowdStrike's Frontier AI Readiness and Resilience Service.